**Q: Why does our AWS role need any permissions on a bucket that the end customer owns for Enterprise Frontier Safeguards, and which ones exactly?**

Your platform needs them to save the bucket on the end customer's Amazon Bedrock project. In Enterprise Frontier Safeguards (EFS), an end customer who holds the S3 bucket and KMS key grants your AWS role this access:

* `s3:GetObject` and `s3:PutObject`, only on `amazon-bedrock-retention-storage-validation/*`
* `kms:GenerateDataKey` and `kms:Decrypt` on the key

The S3 part is narrow. It covers objects under that one prefix, not the whole bucket. The end customer is the one who grants it, so arrange the grant before you reach the step that saves the bucket and key on their project.